**Q: I'm about to build my first skill for Claude and I'm itching to start writing files. Is there anything I should work out beforehand?**

Yes. Anthropic's "The Complete Guide to Building Skills for Claude" advises identifying 2-3 concrete use cases the skill should enable before you write any code. Define each one by its trigger (what the user says), its steps and its result. In the guide's sprint planning example, the trigger is "help me plan this sprint" and the result is a fully planned sprint with tasks created in Linear.

Four questions help with this planning. What does a user want to accomplish? What multi-step workflows does this require? Which tools are needed, built-in or MCP? What domain knowledge or best practices should be embedded?